**Thinking configuration: defaults and limits**

Thinking configuration on Claude Platform covers more than the value placed in the `thinking` field. It also includes display defaults, and it comes with specific limits that apply to a request when thinking is used. A developer who sets up thinking in the Claude API should account for both parts, the default for display and the limits that accompany the feature.